Becoming a Maintainer in the Model Context Protocol (MCP) project requires approval from the Core Maintainers, and becoming a Core Maintainer requires appointment by the Lead Maintainers. Suggestions for making that selection and succession process better can come from another body, one that has no say over which individuals are chosen: the Governance Working Group.